A graduate student named Tomás watches Claude Code open and search dozens of files in his thesis code without asking, then stop and wait the moment it wants to change one line. He suspects a misconfiguration, but this is how Manual mode treats the two kinds of tools. Manual is the label for the `default` permission mode.

In Manual mode, read-only tools such as file reads and Grep run without approval as long as they stay within the working directory and any additional directories. File modifications, meaning edits and writes, do require approval. There is an exception for certain files, such as Claude Code's own plan files and auto memory files, which it can modify without prompting. So Tomás can expect silent reading inside his project and a prompt before his own source files change.